**Q: There's an `OTEL_LOGS_EXPORTER=otlp` variable in our environment for self-hosted Claude Managed Agents. It's never done anything on 0.18.0, so I figured it's dead config I can carry over to 0.20.0.**

It was inert only because 0.18.0 ignores that variable. Release 0.20.0 acts on it. With the value `otlp`, the server log gets sent to your OpenTelemetry collector, and lines in that log can identify people.

Decide whether you want the export. If you don't intend to ship the server log, unset `OTEL_LOGS_EXPORTER` for the new release. If you do, `otlp` is the value that delivers it to the collector. Be careful with other values, because 0.20.0 refuses to start unless the variable holds `otlp`, `console`, or `none`.